An engineering manager is preparing for a new hire who uses a screen reader. Her team works with Claude Code in the terminal, and before the first day she wants to describe to him what the tool's output will be like once it is adjusted for his needs.

In screen reader mode, the Claude Code terminal shows its output as plain labeled lines. The mode is an opt-in form of plain-text rendering built for screen reader users, and its purpose is to let them follow what Claude is doing without a terminal layout in the way.

To see the labeled lines for herself, she can turn the mode on by setting an environment variable:

```
CLAUDE_AX_SCREEN_READER=1
```

She could also run `claude --ax-screen-reader` or add `"axScreenReader": true` to the settings.